**Trying a policy change on one machine first**

Marcus has drafted a new `managed-settings.json` for the engineers at a bicycle manufacturer that runs Claude Desktop on third-party (3P). He could push it to everyone tonight, but he wants evidence that the company's Claude Desktop policy still holds afterward.

The file contains Claude Code managed settings, the administrator policy for Claude Code. Marcus deploys them to a test machine first and starts a new Code session there. He watches for a message that begins:

```
Your organization's policy isn't fully applied
```

If it appears, he looks into the policy status on the device or on the remote host. A session without the message is not proof of success: even with no message, Claude Code can still leave out part of the policy.